"Every morning, you make a choice" opened one of the water bottle descriptions generated in a Claude Cookbook sample run. The text spoke in the second person and told a story about who the buyer is, what they value and the community they join, where another worker had listed specifications. It was the output of the lifestyle-emotional worker, an LLM given that subtask by the orchestrator LLM in the Python orchestrator-workers tutorial of December 19, 2024.